Section 2.2 Background of the FDA clinical protocol template, bundled with the clinical-trial-protocol skill in Anthropic's anthropics/healthcare repository, lists five things to include. First is a summary of nonclinical in vitro or in vivo findings that have potential clinical significance. Second is a summary of relevant clinical research and any history of human use or exposure to the study intervention, including use in other countries and clinical pharmacology studies. The rest are important literature and data, with citations listed in Section 11, References; the applicable clinical, epidemiological or public health context; and the trial's importance along with any treatment issues or controversies.